A shift in code delivery from days to hours, measured as 86% faster, appears alongside a drop of more than 60% in code review issues in one of Anthropic's customer case studies. The company behind these numbers is CodeRabbit, which automates code review for development teams. Anthropic's write-up lists the two figures as what CodeRabbit delivers with Claude doing its AI-powered analysis and feedback.